Lena maintains developer tooling for a game studio. She installed a copy of `claude` herself and wants VS Code's chat panel to run that copy, even though the editor add-on already ships with one of its own.

In the Claude Code VS Code extension, the setting for this is `claudeCode.claudeProcessWrapper`, which names the executable that launches the Claude process. When the extension bundles a binary, Lena should point the setting at a binary from Claude Code v2.1.339 or later:

```json
"claudeCode.claudeProcessWrapper": "/usr/local/bin/claude"
```

An earlier binary can fail with `unknown option` errors. The switch also has side effects that she should tell her team about, because setting the wrapper changes other behavior. For example, conversations can start in a different permission mode, and terminal and tab access is unavailable.